**One of our agents kicked off a dynamic workflow on the new self-hosted Claude Managed Agents release and it failed. Since nothing completed, can we still redeploy 0.18.0?**

No. Starting the run is what counts, not its outcome. After any agent has started a dynamic workflow run, failed ones included, releases 0.18.0 and earlier refuse the database. Getting back to such a release then means restoring your backup, which loses everything written since the backup started. On deployments where no run has happened yet, set `workflows.enabled` to `false` right away to prevent a first one. Be aware of a second trigger for the same refusal: all servers having had the `skills.store` setting at the same time.